**When output got cut off, I've always re-sent the conversation with the partial assistant message last so Claude picks up from there. Is that still fine?**

Not on Claude 4.6 and later models. Sending back an assistant turn that `max_tokens` truncated, as the last message of a Messages API request, counts as a prefill, and those models reject prefills. Agent loops hit this easily, including loops that use the beta advisor tool, because they append each assistant response to `messages` before checking the stop reason.

You have two ways around it. Drop the truncated turn and retry with a higher `max_tokens`. Or, provided the truncated turn contains no `tool_use` block, keep it and follow it with a new user message that continues the response.